`url_not_allowed` is an error code of the Claude API's web fetch tool indicating that a rule blocked the URL. The rule can come from domain filtering, which includes your organization's settings. It can also be an Anthropic-side restriction, with examples that include private addresses, `robots.txt`, and URLs that seem to hold a credential you did not provide. The code appears as the `error_code` of a `web_fetch_tool_result_error`.